A Developer API key, or alternatively a workspace ID, is what ties a Claude Platform request to a workspace. That link also settles whether Enterprise Frontier Safeguards (EFS) applies. EFS, a beta that gives eligible organizations Zero Data Retention, operates per workspace, so a Messages API request whose key or ID points to a workspace where EFS is in effect is covered, whichever model it calls. A request whose key or ID points to a workspace without EFS isn't covered.